**What do user profiles on the Claude API actually buy me? It looks like extra bookkeeping.**

They narrow the reach of safety enforcement. A user profile represents one of your end customers, and its ID goes on every request you make on that customer's behalf. With those IDs in place, Anthropic can distinguish that customer's API traffic from your own usage and from the traffic of your other end customers. A safety enforcement action, such as a restriction or a ban, can then apply to that one user profile instead of your whole organization.

The work is to create a user profile per end customer with `POST /v1/user_profiles`, keep the `uprof_` ID it returns, and send it on every request for them.